**Q: Before I pitch the Claude Files API to my team: do we need to opt in with a header or flag to use it from .NET?**

No beta header is needed. The Files API, which lets you upload a file and reference it by ID in messages, is out of beta. C# code calls `client.Files` directly on an `AnthropicClient`, using methods such as `Upload` and `Download`.

The condition is the package version: the Anthropic C# SDK must be 12.41.0 or later, so check that first. If any of your existing projects still send the earlier beta header, `files-api-2025-04-14`, move them off it and onto `client.Files` with no header.